**Our app calls an internal service and the Claude API. Can I request one Idira SWA token with both audiences to simplify things?**

Don't combine them. A JWT-SVID from Idira Secure Workload Access (SWA) is the short-lived identity token that Workload Identity Federation exchanges for an Anthropic access token. If it lists your internal service's audience alongside Anthropic's, that service could take the token and present it to Anthropic. The JWT-SVID you use for the Claude API should be requested for `https://api.anthropic.com` alone.

With spiffe-helper, which writes the token to a file, the audience goes in `helper.conf`:

```text
jwt_svids = [{
    jwt_audience       = "https://api.anthropic.com"
    jwt_svid_file_name = "token"
}]
```

When fetching in Python with the `spiffe` package, put only that URL in the `audience` set given to `fetch_svid`.